`/v1/organizations/analytics/projects` is the Claude Enterprise Analytics API endpoint for the new projects experience, where a project is one ongoing conversation in which Claude coordinates related work and starts a thread for each task. A second endpoint, `/v1/organizations/analytics/apps/chat/projects`, reports classic projects only, which bundle chats. No project ID appears on both, so call both to cover all project usage. Classic figures exclude usage in the new experience and can drop as users adopt it.